While building an onboarding timeline for a manufacturer's new hires, a developer finds Claude course records with two timestamps and can't tell which one marks the sign-up day. On some records they are far apart.

Claude Academy enrollments from the Admin API carry both fields in UTC, with different meanings. The `created_at` field is when the member first enrolled. For an enrollment that came from Skilljar, the former course site, it holds the date from there, so it suits the "signed up" marker on the timeline.

The `updated_at` field is whichever of these is latest: when Claude Academy recorded the enrollment, when its status or badge last changed, or when the member moved it to the organization. An old `created_at` beside a recent `updated_at` can therefore reflect a move from a personal account, a newly issued badge or a status change.